When the job is to write a formula, adjust formatting, fill in cells, or work on a pivot table or chart, and the file is open in Microsoft Excel, there is a Claude add-in that handles each of those. Its access runs in both directions, so it reads these elements as well as writes them. That add-in is Claude for Excel, one of the four that make up Claude for M365.